# Reference card: what goes in the `tool` field of `tool_addition` and `tool_removal`

In the Claude Messages API, mid-conversation tool changes (beta) use two content blocks. A `tool_addition` block offers a tool to the model, and a `tool_removal` block withdraws one. Each has a `tool` field that says which tool it means. Unless the block defines a tool in the message, that field holds one of three references.

| Target | Reference type | Fields |
| --- | --- | --- |
| A tool declared in the request's `tools` array | `tool_reference` | `name` |
| A single MCP connector tool | `mcp_tool_reference` | `server_name`, `name` |
| An entire MCP toolset | `mcp_toolset_reference` | `server_name` |

The first form looks like this inside its message:

```json
{
  "role": "system",
  "content": [
    {
      "type": "tool_addition",
      "tool": {"type": "tool_reference", "name": "lookup_order"}
    }
  ]
}
```

**Location.** The blocks belong in the `content` array of a `role: "system"` message. They can stand alone or share the array with `text` blocks. Their effect starts at that position and continues onward.

**Placement limits.** The message has to satisfy the usual placement rules for mid-conversation system messages, and it cannot come directly after a paused turn.

**Unresolved names.** If `lookup_order` is missing from `tools`, the request fails with a 400 error. The Claude API also sets `error.details.error_code` to `tool_reference_unresolved`.

**Enabling the beta.** Send either `inline-tools-2026-09-15` or `mid-conversation-tool-changes-2026-07-01` as a beta header, preferring `inline-tools-2026-09-15` on a platform that accepts both. The beta covers the same models as mid-conversation system messages, `claude-opus-5-6` among them.